**Bug triage notes: three MCP tickets closed as expected behavior**

All three reports involve agents on Claude Managed Agents (beta) that call tools on remote Model Context Protocol (MCP) servers.

**Ticket 1: "Log search result is cut short."** The tool returned roughly 180,000 characters. Past 100,000 characters (about 25,000 tokens), Claude Managed Agents automatically saves an MCP tool's output to a file in the sandbox. The model is given a shortened preview together with the file's path, and the whole result can be read from that file. Nothing was lost.

**Ticket 2: "Session was created although the vault has no credential for this server."** The vault, a registered collection of credentials attached to the session, held a credential whose `mcp_server_url` ended in `/api`, while the agent's declared `url` ended in `/mcp`. A different path prevents a match. A missing match isn't grounds for refusing the session: the platform attempts the connection without authentication. This server requires it, which explains the `mcp_authentication_failed_error` that the reporter saw in a `session.error` event. The fix is to make the two URLs refer to the same server.

**Ticket 3: "Old sessions answer, new ones can't be created."** An organization admin had turned off the MCP connector in the Claude Console (a setting that Amazon Bedrock doesn't have). In that state, creating a session fails for any agent with MCP servers. Sessions that were already open keep working without MCP tools and report `mcp_connection_failed_error` for each MCP server as every turn starts.